A freelance translator working through a long contract in Claude notices an offer in her account to restore her usage for free. She wonders whether she can rely on it every week and what exactly it gives back.

The offer is a limit reset. Claude gives limit resets occasionally to eligible plans, so she can't count on one arriving on a schedule. What it restores depends on the type shown. A five-hour reset refills the five-hour session limit. A weekly reset refills the weekly usage limit. A Fable limit reset returns the weekly usage spent on Fable models, leaves weekly usage on other models as it is, and fully refills a five-hour limit if the account has one. She should check which type she has before using it, because a used reset can't be undone.